**Design note: a streaming client for the Claude API**

This note records the assumptions behind our parser for server-sent events (SSE), the format in which the Claude API streams a response. The format we target was introduced in API version `2023-06-01`.

*Text is appended.* Since `2023-06-01`, completions arrive incrementally. A stream delivers `" Hello"`, then `" my"`, then `" name"`. The earlier format was cumulative and delivered `" Hello"`, then `" Hello my"`, then `" Hello my name"`. Our parser concatenates the pieces. A parser built for the cumulative format, which replaces its buffer with each event, would end up holding only the final fragment.

*Dispatch is by event name.* Version `2023-06-01` made every event a named event, where data-only events had been used before. The parser routes each event by its name.

*There is no `[DONE]` marker.* The same version removed the `data: [DONE]` event, so the client must not wait for it. The legacy `exception` and `truncated` response values were removed then too, and we do not read them.

*Unknown events are tolerated.* Anthropic may add variants to enum-like output values without changing the API version, and streaming event types are among them. Additional output values may appear as well, and the conditions for specific error types may change. The parser therefore skips event names it does not recognize and ignores extra fields.

*Existing fields are trusted.* For a given version, Anthropic preserves existing input and output parameters, and usage that follows the documented API is generally not broken. We rely on documented fields without fallback logic.